**Q: I'm developing a plugin in `./my-plugin` and load it with `--plugin-dir` when I start Claude Code. It works, but a plain `claude plugin list` afterward doesn't show it as a session plugin. What am I missing?**

`--plugin-dir` and `--plugin-url` load a plugin for one session only. `claude plugin list` reports such session-only plugins when the flag is part of the same command as the listing, and your later command didn't include it. Put the flag and the subcommand together:

```bash
claude --plugin-dir ./my-plugin plugin list
```

Claude Code then shows the plugin under the heading `Session-only plugins (--plugin-dir / --plugin-url):`. A plugin loaded with `--plugin-url` in the same command is listed under that heading as well.